**Welcome email to a new Ruby developer**

Hi Tomás,

Our project calls Claude through Claude Models on Google Cloud (Anthropic managed), which is Anthropic's Claude API accessed by way of Google Cloud. Here is what you need for local work.

Install the gcloud CLI first, then run `gcloud config get-value project` to see which project it is using. Calls require the IAM role `roles/claude.user` on the project. The grant looks like this, with the real project ID and your Google account's email address substituted:

```bash
gcloud projects add-iam-policy-binding my-project-id \
  --member="user:you@example.com" \
  --role="roles/claude.user"
```

That command works only for someone allowed to change the project's IAM policy. If it's refused for you, tell me and I'll run it. Your account also needs Application Default Credentials.

You won't be able to open the Claude Console with that role, so I'll send the workspace ID myself. I copy it from **Settings > Workspaces**, and you can recognize it by the `wrkspc_` at the start. Export it together with the project ID:

```bash
export ANTHROPIC_GOOGLE_CLOUD_PROJECT="my-project-id"
export ANTHROPIC_GOOGLE_CLOUD_WORKSPACE_ID="wrkspc_01AbCdEf23GhIj"
```

The SDK client reads both variables. So does the `ant` CLI, unless your copy is a version that lacks support for this offering, in which case it ignores them.

For Ruby, install two gems to get `Anthropic::GoogleCloudClient`:

```bash
gem install anthropic googleauth
```

If you end up helping with the PHP admin panel, the counterpart there is `Anthropic\GoogleCloud\Client`, installed with `composer require anthropic-ai/sdk google/auth`. Both clients are in beta.

Lena